Mem0, a persistent memory integration on the Claude marketplace, lets Claude keep three kinds of information once it is connected: user preferences, project context and conversation history. Stored memories are not fixed after they are written. According to Mem0's listing, Claude can search them, update them or forget them as new information comes in.